A model name alone doesn't tell you whether Claude can operate a desktop in your deployment; you also need the platform. Claude Sonnet 4.6 shows why: it is in beta on Claude Platform on AWS and absent from the Amazon Bedrock list. Claude Opus 5.5 is available outside beta on both. This is how support for the computer use tool is organized on the Messages API: only select models have it, each either available or in beta, and every platform has a separate set.